# Comparison: the markers used in privacy-legal setup

The cold-start-interview skill of the privacy-legal plugin (GitHub repository anthropics/claude-for-legal) has Claude use several bracketed markers, each with its own meaning. The configuration file is `~/.claude/plugins/config/claude-for-legal/privacy-legal/CLAUDE.md`.

| Marker | When the skill calls for it |
|---|---|
| `[DEFAULT]` | It goes on everything that the quick start path does not ask. |
| `[PLACEHOLDER]` | It marks a question that the user deliberately skipped. |
| `[POSITIONS UNTESTED]` | It is noted when the data processing agreement (DPA) template or reference privacy impact assessment (PIA) was skipped. |
| `[PENDING]` | It marks unanswered fields in a paused setup. |
| `[premise flagged — verify]` | It tags a conflict over a legal fact that the user stated. |

Quick start asks only Part 0 (role, practice setting, integrations) and the regulatory footprint, so `[DEFAULT]` covers items such as DPA positions, data subject access request (DSAR) timing and PIA thresholds. `/privacy-legal:cold-start-interview --full` runs the whole interview later, and `/privacy-legal:cold-start-interview --redo <section>` repeats one part.

Silent gaps are forbidden. Before writing the profile, Claude is told to list what is still open and ask whether to fill it now.

`[PENDING]` is distinct from `[PLACEHOLDER]`. It appears after the user says "pause", "stop" or "let me come back to this", when Claude is to save a partial configuration with this comment at the top:

```
<!-- SETUP PAUSED AT: [section name] — run /privacy-legal:cold-start-interview to resume -->
```

On the next run the user is offered a choice between resuming and starting over, and answered questions are not asked again.

The last tag arises during the conversation. Where it can, Claude is to sanity-check stated citations, statute numbers, case names, deadlines, thresholds, jurisdictions and registration numbers before recording them, and to ask which version belongs in the profile when they conflict.